**Picking up a teammate's request to Claude in Slack**

One teammate asks `@Claude` for something in a Slack channel, and a second teammate wants to change its direction or continue from the outcome. The second person just replies in the same thread, because steering is open to anyone and not reserved for the original requester. The output also remains visible to the team, ready for someone to take further. Channels work this way under Claude Tag, the version of the Slack app that replaced the earlier per-user Claude in Slack.